Matter workspaces in the ip-legal plugin of Anthropic's claude-for-legal repository keep each client's context separate, and their default state is off. In-house users run at practice level only and never see them. There are two ways to turn them on: they are enabled at cold-start, the interview that writes the practice profile, for private-practice users, or they can be enabled by editing the `## Matter workspaces` section of the practice-level CLAUDE.md.